**Troubleshooting: a build-and-test agent on the Claude Messages API**

The agent here uses the bash tool, through which Claude requests shell commands, and the Anthropic-defined text editor tool, with which it views, creates and edits text files.

**A command behaves differently on its second run.** The bash session keeps its state from one command to the next, so check what earlier commands left behind. For Python or Bash code that should run in a sandboxed container, use the code execution tool.

**One slow tool call holds up everything.** Async tools address this: answer the slow call right away, let Claude continue with other work, and deliver the result once it is ready.

**Old test logs crowd the history.** Context editing clears selected content, old tool results or old thinking blocks for example, as the conversation grows. If a summary is preferable, threshold compaction has the API summarize older context inside the request automatically at a token threshold. On-demand compaction produces a Claude-written summary only when your application asks.

**Each new conversation relearns the project.** Add the memory tool, which lets Claude store and read information across conversations in a directory of memory files.

**Claude should weigh each result before its next step.** Interleaved thinking does this: Claude thinks about each tool result between calls and then acts.

**Developers cannot tell what the agent is doing.** Progress updates are short text notes that Claude writes between tool calls while its reasoning stays hidden. Thinking titles stream short status lines during thinking.

**The loop code is repetitive.** The SDK tool runner executes your tools when Claude calls them and sends back the results. Code that must run before each request and after each response fits SDK middleware.